The Claude Managed Agents team reshaped its API abstractions and the Claude Console UX several times based on what it learned building with its own primitives, according to product manager Jess Yan. She says in "Product development in the agentic era" that even a multi-week doc review would never have surfaced these changes, and that they would otherwise have come up too late through user feedback. The team still debates API shapes and runs raw curl requests to make sure it is happy with the bare-metal experience.